A tutoring site sends a long course reader to Claude with each student request. The developer would like to pay less for the repeated text and would rather not go through the request marking which pieces to reuse.

Automatic caching is the recommended way to use prompt caching, the Claude API feature that caches large context to reduce costs. It takes one top-level argument on `client.messages.create()`: `cache_control={"type": "ephemeral"}`. The API then caches the last cacheable block in the request, and no individual content block needs an annotation. Caching matches on the request's prefix, so the course reader must stay unchanged between calls. In the Python SDK:

```python
import anthropic

client = anthropic.Anthropic()
response = client.messages.create(
    model="claude-opus-5-6",
    max_tokens=16000,
    cache_control={"type": "ephemeral"},  # auto-caches the last cacheable block
    system="You are an expert on this large document...",
    messages=[{"role": "user", "content": "Summarize the key points"}]
)
```